**Claude Cowork wrote a great public announcement for us. Should I just have it post the thing too?**

Post it yourself. A useful test for Claude Cowork is whether you'd trust a smart, quick colleague to do the action unsupervised. If you wouldn't, Cowork isn't the right tool for carrying it out. Posting a public announcement falls on that side of the line, along with sending a legal document to a counterparty or pushing a customer-facing change.

Cowork still has a role in such work. Claude can prepare it, as it did with your announcement, and you ship it. In practice, ask for a draft, review it, and take the final step of posting, sending or pushing on your own.